**Who's behind Autosheet, and can I try it before paying anything?**

Talarian builds Autosheet, the Google Sheets agent plugin in the Claude marketplace. The same team is behind GPT for Sheets – Autosheet, which the plugin's listing credits with 7M+ installs on the Google Workspace Marketplace. That install count refers to GPT for Sheets – Autosheet on Google's marketplace, and it is the listing's own figure. As for trying it out, new Autosheet accounts start with free trial credits, so you can begin running the spreadsheet agent through Claude on those.